Rafael's script prints "unknown" whenever it tries to summarize a Claude Tag network rule. He wrote it expecting the action to be a plain string and the hostnames to sit at the top of the JSON.

The example response of the Claude API's beta Get Bundle Domain endpoint, which retrieves one Bundle Domain (a Bundle's network rule), nests both. `action` is an object with a `type` field, and `match` is an object with five fields: `condition`, `hosts`, `methods`, `path_patterns` and `ports`. This excerpt shows the shape:

```json
"action": {
  "type": "allow"
},
"match": {
  "condition": null,
  "hosts": ["example.com"],
  "methods": ["GET", "HEAD", "OPTIONS"],
  "path_patterns": ["^/docs(/|$)"],
  "ports": [443]
}
```

Rafael fixes the script by reading `action.type` and `match.hosts` from the result of `GET /v1/organizations/claude_tag/bundles/{bundle_id}/domains/{domain_id}`.